**I highlighted five emails at once in Outlook, and one of them has a label my company blocks. What can Claude see of that one?**

Its subject. When you select several emails, Claude for Outlook can see the subjects of all the emails in your selection, and that includes any with a blocked Microsoft Purview sensitivity label. Label blocking is the Enterprise plan setting through which an organization picks labels that Claude does not work with, and it applies when you sign in with an account in your Claude organization. It keeps Claude from reading a blocked email, but subjects in a multiple selection are a case it does not cover. To keep that subject out of view, leave the blocked email unselected.